**`Runner.run(agent, msg)` equivalent in the Claude Agent SDK?**

The counterpart is `ClaudeSDKClient`, which you use as a context manager in Python. Where an OpenAI Agents SDK app hands an agent and a message to `Runner.run`, the ported app runs the agent through that client, with the model, tools and system prompt held in `ClaudeAgentOptions`.

You will also come across a second entry point, the `query()` function, which is stateless. The direct mapping for `Runner.run(agent, msg)` is the `ClaudeSDKClient` context manager, and reusing the same client is also how the OpenAI Agents SDK's client-managed Sessions are ported.